**Is there a flag that adds child agents' text to the main stream?**

*Our coordinator agent on Claude Managed Agents delegates research to a subagent. I remember the session stream as the firehose for everything. Which option makes it include the subagent's partial reply?*

No option does that. In Claude Managed Agents (beta), previews are the `event_start` and `event_delta` events that carry text while the model is still generating it, and a connection previews only the thread it reads. The session-level stream previews the primary thread, and a child thread's previews are never cross-posted to it.

To watch the researcher write, open a second connection to that subagent's session thread stream and opt in to previews there:

```text
GET /v1/sessions/{session_id}/threads/{thread_id}/stream?event_deltas%5B%5D=agent.message
```

Opting in applies per connection, so enabling `event_deltas[]` on the session-level stream does nothing for this one.